If "Automatically approve" is missing from the mode selector in Claude Cowork for members of a Team or Enterprise organization, one setting produces that result when it's turned off. Members get this mode by default, and the organization removes it by going to **Organization settings > Capabilities** and disabling **Allow "Automatically approve" mode**. Leaving that setting in its default on state keeps the mode available to members.